**Handoff note: looking after two Claude Platform on AWS organizations**

Marek, you are inheriting the retail and logistics organizations, each tied to its own AWS account. Claude Platform on AWS is the Anthropic-operated Claude platform that we reach and pay for through AWS, and a few of its habits surprised me.

Moving between the two takes a fresh sign-in. The Claude Console has no organization switcher for Claude Platform on AWS. When you finish with retail, sign out, go back to the AWS Console with the IAM role for the logistics account, and authenticate again from there.

Logistics was created recently, so it began on the Start usage tier, as every new organization does. A usage tier is a fixed step that bundles a set of rate limits with a monthly spend cap, and climbing a step lifts the limits and the cap together. An organization can be promoted automatically once it accumulates a record of paid AWS Marketplace invoices.

Don't read the tier off the **Rate limits** page. Its badge says **Custom tier** for both of our organizations, and for every other organization on this platform, regardless of the tier that really applies.

AWS quota systems are the wrong place to look for these limits, because Anthropic manages them directly. Also plan for ramp limits when logistics goes live. They restrict how quickly an organization's token usage on a given model can grow.